**Q: What do I type to start fixing Qodo's PR feedback, and what happens next?**

With the Qodo Skills plugin for Claude Code, first make sure you are on a branch that has an open pull request (PR). Then say any one of three phrases:

```
resolve pr
qodo fix
fix qodo issues
```

The resolver, a skill named `qodo-pr-resolver` that pulls Qodo review comments from open pull requests, responds by displaying the outstanding issues. It then lets you choose how to proceed, offering either manual review or auto-fix mode. The open pull request on your current branch is the condition for using these phrases.